**Where would I watch for upcoming key changes on the Access Transparency log: the API or somewhere else?**

Watch Anthropic's published key fingerprints table, which lives outside the API. A planned new signing key for the transparency log (beta) is announced there at least 30 days before it signs its first checkpoint. Retired keys are not removed, and they remain in the table with their service dates.

The API shows advance notice in one case. During a planned rotation, where a new key takes over from an old one, the `log_keys` array returned by `GET /v1/compliance/transparency_log/keys` also lists the incoming key through the notice period. A key added beside the current one behaves differently and shows up in `log_keys` after it starts signing, so polling the endpoint alone would miss that announcement.